**Q: I'm new to the legal-builder-hub plugin and a little wary of commands that change files. If I ask it to disable a community skill, I'll get a chance to approve before anything changes, won't I?**

You should, because the skill's instructions require it. Disabling a community skill with `/disable` in the legal-builder-hub plugin, from Anthropic's claude-for-legal repository, works by renaming files: `SKILL.md` becomes `SKILL.md.disabled`, and `hooks/hooks.json`, if the skill ships one, becomes `hooks.json.disabled`. One of the safety rules in the `disable` skill is "Confirm before renaming." It tells Claude to show you the paths involved and to get an explicit `yes` from you before it renames anything.